**Q: A colleague told me the `ant` CLI doesn't support Microsoft Foundry. Is that still true?**

That information is out of date. Anthropic CLI (`ant`) 2.6.0, released on 2026-11-04, added Microsoft Foundry support, so your colleague may be remembering an earlier build. Check that you have 2.6.0 or later.

Version 2.6.0 contained one other feature: an `ids` filter for list workspaces, the operation that lists workspaces. If you also use Amazon Bedrock, note that when 2.15.0 (2026-12-01) introduced `--bedrock-region`, Foundry settings were among those given precedence over it, and `ant auth status` showed which was in use.